A theatre box office runs its seating assistant on Claude Managed Agents. Hoping to show everything as it forms, the developer asks the stream for incremental versions of messages, thinking and tool calls. The server answers with a 400.

Live previews are requested with the `event_deltas[]` query parameter on the stream request, repeated once for each event type. Only `agent.message` and `agent.thinking` are accepted. The developer's third value, `agent.tool_use`, caused the rejection, as any other value would. A request with more than 100 values also returns a 400.

The working request asks for the two supported types (one alone is also valid):

```
GET /v1/sessions/{id}/events/stream?event_deltas[]=agent.message&event_deltas[]=agent.thinking
```

The opt-in belongs to that single connection and not to the session. If the lobby kiosk opens a second stream on the same session, it must send the parameter itself to get previews.